**Two ways to use the improvement in Claude Fable 5.1**

Teams moving from Claude Fable 5 can take the newer model's gains as better results or as savings. For the strongest improvement, look to the higher effort settings, where Claude Fable 5.1 pulls furthest ahead, although gains appear at the other levels too. For savings, lower the effort setting and confirm with your own evals that quality doesn't slip; `low` is a candidate under the same condition. The level at which Claude Fable 5.1 roughly equals Claude Fable 5 at lower cost is `medium`.